**Uploading a Plugin under a name already in use**

Two Plugins in the same plugin marketplace cannot share a `name`. If a Claude Enterprise organization uploads a Plugin whose manifest name is already taken there, the Plugins API refuses the request with HTTP 409. The holder can be identified from `details.plugin_id`, which is present when the name belongs to a Plugin. The `error_code` for this refusal from Create Plugin, `POST /v1/organizations/plugins`, is `plugin_name_taken`.